Two tools, `generate_itinerary` and `text_to_itinerary`, appear under the Tools heading of a travel planning plugin's page in the Claude marketplace. Both names end in "itinerary", which matches the plugin's stated purpose of creating rich, interactive travel itineraries directly in Claude. They belong to the TravExp plugin, listed at claude.com/marketplace/plugins/travexp.